While tidying a plugin catalog, a technical writer notices that one listed link now redirects to a different organization, and another leads nowhere. He wants to know how the automated checks describe each case.

The `owner-liveness-sweep` action in anthropics/claude-plugins-community has a separate finding for each. The redirecting link shows up as `repo_moved`: the repository's canonical `nameWithOwner` no longer matches the listed owner, which happens with a rename or transfer redirect. For that entry, the listed URL should be reviewed or refreshed. The dead link shows up as `repo_missing`: the repository no longer resolves, because it was deleted or made private. Both classes have the severity "Reported", so neither fails the run, and the sweep leaves both listings in the marketplace untouched.